**Why ship scripts in an Agent Skill when Claude can write code on the spot?**

*I've been leaving helpers out on the theory that Claude will generate whatever it needs. Is bundling them redundant?*

It isn't. An Agent Skill can include executable files next to its `SKILL.md` instructions, and a pre-made utility script pays off even for code Claude could have written. There are four benefits:

1. **Reliability:** a prepared script is more dependable than generated code.
2. **Tokens:** the code doesn't have to be included in the context window.
3. **Time:** no code generation step is required.
4. **Consistency:** every use runs the same logic.

A helper such as `analyze_form.py`, which extracts form fields from a PDF, fits this pattern: you write it once and Claude runs it whenever the task comes up.